`DISABLE_UPDATES` is an environment variable added in Claude Code 2.1.118. It completely blocks all update paths, and that includes running `claude update` manually. The variable is stricter than `DISABLE_AUTOUPDATER`, the other update-related variable with a similar name. With `DISABLE_UPDATES` in effect, the following command is blocked as well:

```bash
claude update
```